A freelancer looks after two sites that both want Claude-written product descriptions. One is a PHP storefront for a furniture maker. The other is a Ruby application for a bookshop, type-checked with Sorbet, whose owner wants text to appear as it is generated. She is about to copy raw HTTP snippets into both projects.

Official Anthropic client SDKs for the Claude API exist for both languages. The PHP SDK is `anthropic-ai/sdk` on Packagist, latest version `1.25.0`, and it uses value objects and the builder pattern. The Ruby SDK is the `anthropic` gem on RubyGems, latest version `2.25.0`. It offers Sorbet types, which fit the bookshop's type checking, and streaming helpers, which serve the progressive display. She adds the matching package to each project and uses it as a general-purpose Messages API client.